**Running the MCP Inspector without authentication**

An MCP Inspector v2 backend with no token check hands two abilities to whatever can connect to its port: starting processes under your account, and using the OAuth tokens that the Inspector is holding. Exactly two values of one setting produce that state, `true` and `1`. Writing `false` or anything else keeps authentication active. The setting is `DANGEROUSLY_OMIT_AUTH`, and it does not belong on a backend bound beyond loopback.